The address that a construction firm's engineer used for Claude's link to the site-scheduling tool came from an old chat message, and a colleague remembers a different one. Comparing chat history won't settle which is right.

In Claude Enterprise, the correct domain and ID of an MCP tunnel are read on that tunnel's page in claude.ai. The person who opens the page is an Owner, meaning someone with the Owner or Primary Owner role. The path is **Organization settings > Tunnels**, at https://claude.ai/admin-settings/tunnels.

The engineer asks an Owner to open the correct tunnel's page and read out both values, then edits each wrong one in the install without deploying yet. If the page marks a research preview tunnel (a **Beta** badge, **Beta token**, or no **Connect tokens** section), the correction steps require release 3.0.0 or later.